The infrastructure team at a ferry-ticketing company keeps every template in version control. After reading the seven-role CloudFormation template that Anthropic publishes for a customer-held Amazon S3 bucket, a teammate proposes committing that text and letting the pipeline run it.

That published copy, part of Enterprise Frontier Safeguards (EFS) on Claude Platform, exists for review only. It shows each role's full policy, but `o-xxxxxxxxxx` stands where Anthropic's AWS organization ID belongs, and a setup built from it fails **Test setup**. Its header explains how to deploy, yet the copy must not be deployed, and no trust policy should be lifted from it.

The file to run comes from the Claude Console, in the **Create in AWS** step of the **Connect storage** dialog box. For a customer-held bucket, that step's commands already carry the platform company's organization ID and the customer's user profile ID.